**Our US bucket is in `us-west3`. How do I pick a location for the key ring?**
*We decided to use our own key with Enterprise Frontier Safeguards, and I haven't touched Cloud KMS before.*

Choose a location that fits your data residency rules. One key can serve several regions of Enterprise Frontier Safeguards (EFS, beta) for Claude models on Google Cloud. Create the key ring first, then an HSM-protected encryption key inside it, using the same `LOCATION` in both commands:

```bash
gcloud kms keyrings create KEY_RING \
  --project=KEY_PROJECT_ID --location=LOCATION

gcloud kms keys create KEY \
  --project=KEY_PROJECT_ID --keyring=KEY_RING --location=LOCATION \
  --purpose=encryption --protection-level=hsm
```

The key is optional. Once it's in use, disabling it cuts off access to the encrypted records and also stops your end customers' requests.